**`data: "@./scan.pdf"` and automatic base64 in `ant`**

`data: "@./scan.pdf"` fills the `data` field of a base64 document source with a local PDF. The Anthropic CLI (`ant`) base64-encodes binary files referenced with `@` on its own, so the reference goes straight into `--message`:

```sh
ant messages create --model claude-opus-5-6 --max-tokens 1024 \
  --message '{role: user, content: [
    {type: document, source: {type: base64, media_type: application/pdf, data: "@./scan.pdf"}},
    {type: text, text: "Extract the text from this scanned document."}
  ]}'
```

Two prefixes override the automatic choice: `@data://` forces base64, and `@file://` forces text.